**Why would I install a "console exporter" for Claude tracing, and can I skip it?**

*New to telemetry. I don't want dependencies that I don't understand.*

An exporter is the OpenTelemetry component that sends spans, the records of traced operations, to a destination. A console exporter prints them, which lets you see the Anthropic SDK's spans before you connect an observability platform. Whether you install anything depends on your application. If it already uses the OpenTelemetry SDK, that install isn't needed, and you only install or upgrade the Anthropic SDK. If it doesn't use the OpenTelemetry SDK yet, install it with a console exporter. In a Python application, for instance, that is one extra command:

```bash
pip install opentelemetry-sdk
```